Regulars of a board-game café book tables through a login page that is about to gain a Claude sign-in button. The developer wants to deploy it and try it himself without handing customers something broken.

The setting to check is **Who can link**, on the OAuth app's **Settings** tab in the Claude Console. While it reads **Test users only**, everyone else who visits the login page would see a button that fails for them. Before deploying to test sign-up from your connector (the **Continue with Claude** dialog box in the Signing in with Claude beta), he does three things. He adds the test Claude account's email address to the **Test users** list. He shows the button only to test users, for example by checking a cookie. Finally, he makes sure that the login page recognizes his browser as a tester's.